**The install summary says `Run /reload-plugins to apply.`**

A computer science student installs her first plugin through the `/plugin` panel in Claude Code. She expected the summary to end with `Plugin is now active.`, but it ends with `Run /reload-plugins to apply.` A second notice, `Plugins changed. Run /reload-plugins to activate.`, can appear at the same moment. She wonders whether she has to type something.

From Claude Code v2.1.268 on, she doesn't have to start the reload herself. The panel closes and Claude Code runs `/reload-plugins` for her. If a response is still streaming, the reload is queued until that response finishes.

Her job is to read what the reload prints. `Reloaded:` followed by counts of plugins, skills, agents, hooks, and servers means the plugin is now active. A line asking for `/reload-plugins --force` means it isn't active yet.